**Push and poll variants of the MCP Events GitHub example**

Push and poll can replace webhook delivery in the GitHub example of MCP SEP-3415 (Events extension, created 2026-10-05). The upstream leg, from GitHub to the MCP server, is identical in all three modes.

- **Push:** the client calls `events/stream` instead of `events/subscribe`. The forward proxy and the keepalive refresh are dropped, and the event arrives as a single `notifications/events/event` from server to SDK.
- **Poll:** the subscribe call and the forward proxy are dropped. The SDK loops `events/poll` with the subscription inline, and events come in the poll response.